**Where `2560Mi` and `7Gi` come from**

A memory request of `2560Mi` and a limit of `7Gi` are what you get by adding 1 GiB to the chart's default memory, the increase required when a self-hosted Claude Managed Agents server on Kubernetes turns on the Files API (preview). You set them alongside the name of the file store, shown here for Azure Blob Storage:

```yaml
server: {resources: {requests: {memory: 2560Mi}, limits: {memory: 7Gi}}, config: {files: {store: {backend: azure, azure: {account: acmecmafiles, container: files}}}}}
```

All of this goes in the server values file, inside its `server` block.